The terminal has stopped scrolling after a small practice run, and a microbiologist cannot tell whether it finished properly. The nextflow-development skill in Anthropic's Bio-Research plugin (knowledge-work-plugins repository) gives two checks for an nf-core test-profile run, the small-data run that must pass before real data is analyzed:

```bash
ls test_output/multiqc/multiqc_report.html
grep "Pipeline completed successfully" .nextflow.log
```

The first command confirms that the MultiQC report exists under `test_output`, the output directory named by `--outdir test_output` in the general test command. The second searches the Nextflow log, `.nextflow.log`, for the message "Pipeline completed successfully". With the report present and the message found, he has verified the test. If the test fails, the skill points to references/troubleshooting.md, and his real samples wait until a test run passes.